The caching check in a code-based Claude API cost profile has a code half and a usage half. In the code, it looks for `cache_control` breakpoints that are already in place for prompt caching. In real usage, it looks at what `cache_read_input_tokens` and `cache_creation_input_tokens` show in practice. The breakpoints show what was set up, and the two token counts show what the traffic does with that setup.